**Migration memo: custom Agent Skills on Claude Models on Google Cloud (Anthropic managed)**

*Situation.* Two product teams, Search and Billing, each maintain custom Agent Skills, which are packages of instructions and resources built around a `SKILL.md` file. Each team wants sole control over its own Skills. The draft plan puts both teams in one Google Cloud project with a workspace apiece.

*What the teams are used to.* On the Claude API, the sharing scope is the workspace, and all of its members can access an uploaded Skill. In Claude Code, developers keep personal Skills in `~/.claude/skills/` and project Skills in `.claude/skills/`, or distribute them through Claude Code plugins.

*Why the draft plan fails.* On Claude Models on Google Cloud (Anthropic managed), a Skill belongs to exactly one workspace, yet an IAM role applies across every workspace in the Google Cloud project. A role granted so that a Search engineer can manage Skills therefore also applies in the Billing workspace. Workspaces on this platform do not separate who can read, use, or manage Skills.

*Revised plan.* Search and Billing each get their own Google Cloud project, because separate projects are the way to separate access.

| Layout | Separates access to Skills? |
|---|---|
| One project, two workspaces | No |
| Two projects | Yes |

*Retention.* Project layout governs access and is a different matter from data retention. Agent Skills is not covered by zero data retention (ZDR) arrangements. Skill definitions are retained under Anthropic's standard data retention policy, and Skill execution data falls under that same policy.